**The `@opentelemetry` packages used with the Anthropic TypeScript SDK**

`@opentelemetry/api`, `@opentelemetry/sdk-trace`, `@opentelemetry/context-async-hooks` and `@opentelemetry/core` are installed from npm when a TypeScript application traces the Anthropic SDK and has no OpenTelemetry SDK in use yet. They set the application up with the OpenTelemetry SDK and a console exporter, which prints the spans that the Anthropic SDK emits. One command covers all four:

```bash
npm install @opentelemetry/api @opentelemetry/sdk-trace @opentelemetry/context-async-hooks @opentelemetry/core
```